`meeting_service_interface.h` and `meeting_service_components/meeting_chat_interface.h` are the two headers that a Windows C++ app must include to use meeting chat with the Zoom Meeting SDK. The chat example in the partner-built Zoom plugin for Claude, in the anthropics/knowledge-work-plugins repository, lists them as its required headers:

```cpp
#include <meeting_service_interface.h>
#include <meeting_service_components/meeting_chat_interface.h>
```